Wen has just joined a small startup and must find out what Claude can do before a planning meeting. Reading reference pages is not sticking, and she would rather learn by running things and seeing results.

Two interactive routes suit her. A reference answer in the evaluation for the Claude Cookbook's retrieval augmented generation guide (July 2, 2024) named them as the Claude Cookbooks and the Developer Console with its prompt generator tool.

She can work through a Cookbook guide, such as the one that builds and evaluates a retrieval augmented generation system, and she can open the Developer Console to try the prompt generator. In that guide's recorded evaluation, the judge, Claude 3.5 Sonnet, rejected an answer that gave "Claude for Sheets usage examples" as the second route, because it left out the Developer Console.